Thousands of spans from a dozen microservices flood the observability platform at a grocery-price comparison site, and the developer cannot tell which ones came from Claude. Spans emitted by the Claude API are found by filtering on `service.name` = `claude-platform`. To produce some on demand without touching application code, open the Claude Console, select a workspace that the telemetry destination covers, and send a Messages API request in playground. The destination is the setting that gives the API your platform's OTLP endpoint and authentication, and it receives spans only from workspaces it covers. A Messages API request from your own application, or a Managed Agents session started in that workspace, works as well. Then apply the `claude-platform` filter to locate the request's spans.